`claude_science_memory_enabled`, `claude_science_custom_connectors_enabled` and `claude_science_custom_skills_enabled` are three update types in the Claude Compliance API. In that order, they record organization-level changes to the memory, custom connectors and custom skills settings of the standalone Claude Science desktop app. Each is the `type` of an entry in the `updates` array of a `ClaudeOrganizationSettingsUpdated` activity from `GET /v1/compliance/activities`, and each has `current_value` and `previous_value` fields that are boolean or null.